**Does Claude ship detection changes at Doppel on its own, with no human involved?**

No, a person gives final sign-off. In Anthropic's Doppel case study, the self-healing loop begins with an outside signal, such as a customer correcting a verdict, an analyst reclassifying an alert or a new threat vector appearing. Claude triages the signal to determine whether the gap lies in how Doppel understands email threats or in the pipeline itself. When it is a gap in understanding, Claude diagnoses the miss and proposes a detection change, and a separate Claude validator checks that the change generalizes beyond the example. Changes that hold up against the evals go to a human for approval, and the improvement then carries through to Doppel's faster models.